**Claude returned an enum value that isn't in my schema. Bug?**

*Using structured outputs on Claude Haiku 5.5 with this schema, I got `"Conversation Topic 3"`. I thought enums were matched exactly.*

```json
{
  "type": "string",
  "enum": ["Conversation Topic 1", "Conversation Topic 2", "Conversation topic 3"]
}
```

Exact capitalization isn't guaranteed on that model. On Claude Mythos Preview and models versioned 5.5 or lower, a string `enum` or `const` value can differ from your schema in capitalization alone, most often in the first letter of a word that follows a space. Here the lowercase "t" became "T". It can happen in JSON outputs and in strict tool use alike. You get no signal either: the response completes normally, with no error and no special `stop_reason`.